**One bad entry in a managed policy**

A single invalid permission rule in your organization's Claude Code policy is skipped on its own, with a warning about that entry. Claude Code repairs entry by entry where it can, and afterward removes whatever value remains invalid, except under keys that fail closed, which are treated restrictively rather than removed. The same order holds whether the policy came from a managed settings file, an MDM profile, a registry value or a server-managed payload, and it is how Claude Code responds when one of them fails schema validation.